An investor reviewing services firms sees the same pattern in every plan: to double revenue, double the staff. He asks whether any software consultancy intends to grow differently.

Headstart states such an intention in Anthropic's case study on the company. Headstart develops enterprise software for clients, and its goal is to remain "AI-native" as it grows. The case study explains what that means in practice: using tools like Claude to maintain exponential productivity gains instead of scaling linearly with headcount. Scaling linearly with headcount is the pattern the investor knows, in which output rises only in step with the number of people hired. This is a goal for Headstart's growth. The case study adds that Headstart can already handle multiple complex projects simultaneously and sees each update from Anthropic as an opportunity to revolutionize software development.